# Changing Claude Code Settings: The Three Routes

Settings are the JSON keys that control how Claude Code behaves, including which model it starts with, what it runs without asking, and how it looks in the terminal. A setting can be changed in three ways: through the `/config` menu, by editing a settings file, or from the command line for a single session.

## The /config menu

Typing `/config` inside Claude Code and opening the **Config** tab brings up a short list of personal options, among them theme, editor mode, and verbose output. The list is not a catalogue of every settings key, so a key that is missing from it has to be changed another way. When you know which option you want, you can skip the menu and pass `key=value` directly:

```text
/config verbose=true
```

Claude Code saves a menu change for you, and the destination depends on the option. Most options are written to `~/.claude/settings.json`, the user settings file in your home directory. The output style goes to `.claude/settings.local.json`, the personal file inside the current project. The global config options go to `~/.claude.json`.

## Where the menu is unavailable

`/config` belongs to the terminal interface. Neither the VS Code chat panel nor the desktop app opens it. In those two places, you change settings by editing a settings file or by using the app's own settings. The terminal, the VS Code and JetBrains extensions, and the desktop app all read the same settings files on your machine.